**Pre-launch checklist for a multi-window coding job on Claude Opus 4.6**

Go through these items before starting a task that will outlast one context window.

**Setup**

- [ ] *The first window has a prompt of its own.* Its job is the framework, meaning tests and setup scripts. A different prompt drives subsequent windows through a todo-list.
- [ ] *Claude is encouraged to write a setup script.* A file such as `init.sh` should gracefully start servers and run test suites and linters, so that each fresh window is spared the same groundwork.
- [ ] *Tests come before implementation.* The prompt asks Claude to create them up front and record them in a structured file, for example `tests.json`, which improves long-term iteration.
- [ ] *Tests are protected in writing.* The prompt says that removing or editing a test is unacceptable, and gives the reason: functionality could end up missing or buggy.

**Boundaries**

- [ ] *Routine work is permitted.* Following Anthropic's sample prompt for Claude Opus 4.6, local and reversible actions such as editing files or running tests are encouraged.
- [ ] *Risky work requires a question.* Claude is told to weigh reversibility and potential impact, and to ask the user before anything that could be destructive, is hard to reverse or affects shared systems.
- [ ] *Visible actions are listed separately.* The sample gives operations that others can see a category of their own: pushing code, commenting on PRs or issues, sending messages and modifying shared infrastructure.

Under these rules the agent may run the test suite and edit source files freely, and the prompt directs it to ask before pushing the result or announcing it in a pull request comment.